**Last week we retired one of the Docker Compose hosts behind our Claude Enterprise MCP tunnel, and we couldn't revoke its token right away because a second host was using the same one. How should we have set this up?**

Each install of the tunnel stack, meaning each cluster or host that serves the tunnel, should have had a connect token of its own. With separate tokens, an Owner can revoke the departing install's token on the tunnel's page while every other install stays connected.

A shared token forces the extra work that you ran into. You have to keep it alive through the whole removal and then replace it on the install that remains. On Docker Compose, the token is the `connect-token` entry in the install's `data/` directory.